**`background_tasks` and `session_crons` in Claude Code Stop hooks**

`background_tasks` and `session_crons` are two arrays in the input of a Claude Code `Stop` hook, the hook that runs when the main agent finishes responding. The first lists in-flight tasks and the second lists session-scoped scheduled wakeups. Together they let a hook tell "session is done" apart from "session is paused waiting for background work to wake it back up". Both arrays are present when the task registry is reachable, and they are empty when nothing is in flight or scheduled.